Production debugging calls for targeted debugging and is a poor match for a loop that feeds Claude the same prompt repeatedly. So are one-shot operations, work with unclear success criteria, and tasks that need human judgment or design decisions. Better matches are tasks that tests or linters can verify automatically, well-defined jobs with clear success criteria, work that needs refinement over several passes, such as getting tests to pass, and greenfield projects that the user can leave running. This guidance comes from "When to Use Ralph" in the README of Anthropic's Ralph Loop plugin for Claude Code.